The product counsel handoff in the use-case-triage skill (ai-governance-legal plugin, Anthropic's claude-for-legal repository) covers use cases that are new product features involving AI. Claude is instructed to tell the user to loop in product counsel if the use case is part of a product launch, and to suggest the following command if the product-legal plugin is installed:

```
/product-legal:launch-review
```

According to the skill, that launch review detects the AI component and routes to the ai-governance-legal plugin.